An implementation lead has just finished setting up a new subsidiary in TRES Finance and wants to confirm that every wallet made it in. Onboarding verification is one of four uses that the tres-report-advisor report catalog, in the TRES Finance plugin for Claude Code, gives for the Organization Wallets report. She exports it and checks the addresses against the ones that she was asked to add.

The other three uses are audit preparation, where the report gives evidence of monitored addresses, wallet registry review, and compliance documentation. If she then wants to see what each wallet holds, the catalog points to a related report, Asset Balances, which gives balances per wallet.